**New to this: I turned on Claude Code's OpenTelemetry export and I get prompt events, but the actual words I typed aren't there. Did I misconfigure something?**

Nothing is broken. The `claude_code.user_prompt` event has a `prompt` attribute for the prompt content, and Claude Code redacts it by default. To export the text, set `OTEL_LOG_USER_PROMPTS=1` before you start Claude Code:

```bash
export OTEL_LOG_USER_PROMPTS=1
claude
```

Be aware of one side effect. If `OTEL_LOG_ASSISTANT_RESPONSES` is unset, this same variable also turns on export of Claude's response text in `claude_code.assistant_response` events. Add `OTEL_LOG_ASSISTANT_RESPONSES=0` if you want prompts only.